**Approval prompts stopped appearing after adding async tools**

An application showed its approval dialog whenever a Claude Managed Agents (beta) session went idle, and that worked until the session gained async tools. Now calls sit unanswered, because the session can remain `running` while a call awaits confirmation. Open workflow runs have the same effect. The fix is to stop keying on `session.status_idle` and to send `user.tool_confirmation` when the tool call itself arrives. The trigger becomes any `agent.tool_use`, `agent.mcp_tool_use` or `agent.custom_tool_use` event whose `evaluated_permission` is `ask`.